A hook or a Bash tool command in Claude Code can find out which effort level is currently active, a capability that dates from release 2.1.133. Hooks have two routes to the value, one in their JSON input and one in their environment, while Bash tool commands use the environment route. The JSON input field is `effort.level`, and the environment variable is `$CLAUDE_EFFORT`.